# Questions before rolling out Auto-connect with your identity provider

These answers concern the `oauth.enterpriseManaged` switch, which lets Claude Desktop 20.10192.0 or later connect a user to a managed MCP server set to **Bring your own client** through the organization's identity provider, with no click.

**How must users sign in to Claude Desktop itself?**
Through `inferenceIdpOidc` or `bootstrapOidc`, with four values in `scopes`: `openid`, `profile`, `email`, and `offline_access`.

**Does the gateway notice the change?**
With `inferenceIdpOidc`, it does. That route needs `bearerTokenType` set to `access_token`, which sends the gateway the user's access token where it used to get the ID token. Prepare the gateway first.

**Can `bootstrapOidc` share the client of `inferenceIdpOidc`?**
No. Give it a separate `clientId`.

**When is the identity provider changed?**
Last, once all devices have the sign-in settings above. The client used for that sign-in is then allowed to request access to the connector's service without a client secret. Okta administrators register it as an AI agent with **Client ID only**.

**What happens to people who already connected with a click?**
Claude Desktop 20.24353.0 or later moves them to the account named by the identity provider, and it can be a different account. The move is tried after an app start, an app sign-in, or the opening of the connectors list, unless the server is in use.

**What if the move doesn't work?**
The connection under the user's own account remains, and Claude Desktop offers **Reconnect**.

**Can the rollout be undone?**
Yes. In 20.24353.0 or later, after the switch is turned off, a moved user goes back to their own account when the access token expires or the app restarts.